**Total beginner question: what does `view` do when listing memories, and what am I allowed to put in it?**

`view` decides whether the text of each memory is included. A memory in Claude Managed Agents is a text document in a memory store, and its text sits in the `content` field. The memory list endpoints accept `view` with one of two values, `"basic"` or `"full"`, and that value controls whether `content` is filled in.

Pass `"full"` when you want to read the documents from the list itself, as in an export, and `"basic"` when you don't need the text. ListMemories is `GET /v1/memory_stores/{memory_store_id}/memories`. Retrieving a single memory already defaults to `"full"`. All of these calls are in beta under the header `agent-memory-2026-07-22`.